A data science manager asks which model Claude uses in the team's Slack channel. Nobody remembers choosing one, and she wants to know what happens in that case.

The `model` setting of a Claude Tag Slack channel holds the answer. It is a String containing either a model identifier or the name of a model line. The nearest settings level that sets it decides, and when no level sets it, Claude uses the product's default model.

The value can be read with the `anthropic_beta_claude_tag_slack_channels` data source of the Anthropic Terraform provider:

```hcl
data "anthropic_beta_claude_tag_slack_channels" "team" {
  slack_workspace_id = "T0123ABCD"
  slack_channel_id   = "C0456EFGH"
  include_inherited  = true
}
```

Because `include_inherited` is `true`, `settings.model` reflects the levels above the channel, and `sources.model` names the settings level that the value comes from.